To turn on context editing from Java, treat it as a beta feature of the Claude API. Import the Anthropic Java SDK's beta version of `MessageCreateParams` from `com.anthropic.models.beta.messages`, along with `BetaMessage` from the same package, and route the call through `client.beta()`. The header that enables the feature is named for context management: `AnthropicBeta.CONTEXT_MANAGEMENT_2025_06_27`.

```java
import com.anthropic.models.beta.messages.BetaMessage;
import com.anthropic.models.beta.messages.MessageCreateParams;

MessageCreateParams params = MessageCreateParams.builder()
    .model(Model.CLAUDE_OPUS_5_6)
    .maxTokens(1024L)
    .addBeta(AnthropicBeta.CONTEXT_MANAGEMENT_2025_06_27)
    .addUserMessage("Hello, Claude")
    .build();

BetaMessage message = client.beta().messages().create(params);
```